**`output_config.format`: schema-following JSON with a `user` message last**

`output_config.format` turns on structured outputs in a Claude Messages API request, and structured outputs make the response follow a JSON schema. They are the replacement for a prefill (a closing `assistant` message that Claude continues) when the goal is schema-following JSON. The request's `messages` array ends with a `user` message. Leaving a prefill in place doesn't work: Claude 4.5 and earlier models accept prefills in general, but return a 400 error when a prefill and `output_config.format` arrive together.